Before you start a Claude Code watch, in which Claude keeps working on your pull request from your session, look at the pull request's labels. A PR Steward label refers to the agent that an organization sets up, and you need to take over from that agent before the watch begins. PR Steward is not the same as the `/steward` command, which runs in your Claude Code session.